The design rules in the anthropic-sdk-rust `CLAUDE.md` begin by asking how the repository already does a thing. A new sibling follows the shape of the existing ones, and a shared helper is extended rather than copied into a feature's folder. A helper with one caller is inlined. Extracting a helper means moving every existing caller to it in the same PR. Names say what things mean, not how they are built. Files are ordered by importance, with small internal helpers at the bottom. A cache is added only for a measured cost, and the PR gives the number.